# How to review a newly generated STACK.md in the On-Call Kit

Anthropic's On-Call Kit (anthropics/oncall-kit) maps capabilities, the generic roles that its skills refer to, onto real tool connections in a file named `STACK.md`. `oncall-setup` writes that file from `templates/STACK.md` during Phase 0 (Discover). These steps walk through the result.

1. **Read the header.** It gives the generation date, the channel and the words "Probed by: oncall-setup". If connections have changed since that date, regenerate the file.

2. **Count the rows.** The template covers eight capabilities: `metrics`, `logs`, `pager`, `code`, `alert-channels`, `incidents`, `deploys` and `flags`. Each row has a Capability, Bound to, Probe result and Notes cell.

3. **Separate verified from untested.** The Probe result cell records what `oncall-setup` confirmed and what it did not try. The template's placeholder row for the pager shows both parts:

```
| `pager` | {{e.g. the PagerDuty connection}} | {{✅ read last 5 incidents; NOT tested: creating pages}} | {{service + escalation policy names}} |
```

   The `flags` placeholder works the same way: flag states and change history were read, while writes went untested because none are permitted.

4. **Check the Gaps section.** Any capability left unbound is listed here along with what degrades without it. The template's example concerns a missing pager:

```
- {{e.g. no `pager` connected → paging routine skipped; page-severity
  incidents fall back to @-mentioning {{@escalation}} per ONCALL.md}}
```

   In that case the paging routine does not run, and incidents severe enough to page are handled by @-mentioning the escalation contact, as `ONCALL.md` sets out.